`"summarized"` and `"omitted"` are the two `thinking.display` values in the Claude Messages API that need no beta header. With `"summarized"`, reasoning blocks and progress update blocks both contain summary text, and nothing marks which text is an update and which is reasoning. With `"omitted"`, both kinds of block are empty, and a stream sends no thinking text, so the answer starts sooner.

```json
{
  "thinking": {"type": "adaptive", "display": "summarized"}
}
```